A tool that keeps failing, or one that takes a long time per call, stands out when failures and median duration are shown beside call counts. For a Claude Managed Agents (beta) session, a Developer or Admin finds those numbers in the Inspector side panel of the Claude Console session viewer. Picking the suspect tool lists its calls, each of which can be followed into the transcript. The tab with this breakdown of the agents' configured tools is named Tools.